**Q: I was planning to have Zoom Scribe join our meetings as a bot and transcribe the audio live while people talk. That's what it's for, isn't it?**

No. The Zoom plugin for Claude, a partner-built plugin in anthropics/knowledge-work-plugins, rules out both halves of that plan in its Scribe Transcription Pipeline use case. It says not to use Zoom AI Services Scribe for live in-meeting media stream ingestion, and not to use it for bot-style participant join and raw recording. It points elsewhere for those jobs: the `rtms` skill for live media streams, and the `meeting-sdk/linux` skill for visible meeting bots. Scribe is for input that is already a file or storage object.